**Which model and permission mode a new background session gets**

Look at the header of Claude Code's agent view before starting a task, because the model displayed there is the one the new session will use. Its starting permission mode is determined by the way agent view was opened. Once you describe the task in the input and hit `Enter`, a row appears and reports whether the session is working, waiting on you, or done. This action is called dispatching a session. Agent view itself (`claude agents`) is a research preview.